**Decision Guide: When Pagespool's Color Palette Generator Fits the Question**

Pagespool's Color Palette Generator, a plugin in the claude.com marketplace, contains a component named color-palette-generator whose description says when to use it. Three checks help match a request to the plugin.

**1. What kind of question is being asked?** The color-palette-generator component is meant for two kinds: which colors go together, and what color something should be. Its description offers examples of each.

- Which colors go together: what goes with a green sofa, or what goes with navy blue at a wedding.
- What color something should be: what color to paint the walls or the front door.

**2. What is the starting point, and how many colors are needed?** The plugin works from one color or from an idea. A person who has already settled on navy blue has a color to start from, while a person with no color chosen can begin with an idea. In either case the palette holds up to eight colors that fit together.

**3. Where should the colors be seen?** The plugin's listing says that Claude explains what each color is for and presents the colors with their hex codes, the hexadecimal values that identify colors, in one of these settings: a house, a room, a website, a brand sheet or a wedding invitation. A question about a green sofa lines up with the room, a front door with the house, and navy blue at a wedding with the invitation.